A manufacturing company issues its own server certificate for the tunnel that connects Claude to a parts database. The certificate hasn't expired, its issuing authority is active on the tunnel, and the route name uses hyphens. Even so, every request fails at the handshake.

With an MCP tunnel in Claude Enterprise, a `tls handshake failed` line that recurs for each request in the proxy's log means Anthropic rejects the proxy's certificate. The developer has already ruled out three of the four causes to check. The remaining one is that a certificate supplied by the organization misses a requirement.

The developer checks the server certificate, consulting the MCP tunnel certificate requirements, which set the rules for an organization's certificate authority (CA) and server certificate. If it falls short, the developer renews the server certificate with one that passes the check.